A webhook endpoint, registered in the Console, receives notifications of session state changes from Claude Managed Agents (beta), which removes the need to poll. Two habits belong in the handler. Verify each delivery with HMAC before acting on it. Then fetch the details, since the payload that arrives is thin and does not carry them in full.